When a safety research project using Claude cannot wait for a decision on free credits, the applicant can buy API credits and start right away. A pending application does not block that purchase. The wait arises because applications are reviewed once a month, on the first Monday, which is the evaluation schedule that Anthropic uses for its External Researcher Access Program for AI safety and alignment researchers.